A restaurant-ordering assistant uses Priority Tier on the Claude API, and its operations engineer wants a dinner-rush alert when that capacity runs low. His monitor only collects headers beginning with `anthropic-ratelimit-`, so it misses the numbers he is after.

Priority Tier token rate limits are reported under a different prefix:

```
anthropic-priority-input-tokens-limit
anthropic-priority-input-tokens-remaining
anthropic-priority-input-tokens-reset
anthropic-priority-output-tokens-limit
anthropic-priority-output-tokens-remaining
anthropic-priority-output-tokens-reset
```

The `-limit` headers give the maximum Priority Tier input or output tokens allowed within any rate limit period. The `-remaining` headers give the tokens left before being rate limited, rounded to the nearest thousand. The `-reset` headers give the RFC 3339 time when the limit is fully replenished.

He adds the `anthropic-priority-` prefix to the monitor and alerts on the two `-remaining` values. These six headers are for Priority Tier only, so the monitor must tolerate their absence elsewhere.